`catalyst-calendar`, from the equity-research plugin in Anthropic's anthropics/financial-services repository, specifies its output in the fifth and last step of its workflow. It lists an Excel workbook that holds the calendar view with sortable columns, and a weekly preview email or note written in markdown. A third item, integration with Google Calendar, is marked as optional.